Besides naming the organization and workspace of the current login, `ant auth status` watches for one specific conflict. In the `ant` CLI for the Claude API, an environment variable can take priority over the credentials set up by `ant auth login`. Whenever such a variable is overriding the login, `ant auth status` says so with a warning. The complete ranking of credential sources is known as credential precedence.